A publishing company has switched monitoring tools, and Lucia, its systems administrator, cannot remember which old endpoints are still registered in the company's Anthropic organization. She wants an inventory first and a way to drop stale entries second.

The Anthropic TypeScript SDK calls these entries telemetry destinations. `client.organization.telemetryDestinations.list({ ...params })` sends GET /v1/organizations/telemetry_destinations and returns a `TelemetryDestinationsPageCursor`. To drop one, `client.organization.telemetryDestinations.delete(destinationID)` sends DELETE /v1/organizations/telemetry_destinations/{destination_id} and returns a `DeletedTelemetryDestination`.

```ts
const destinations = await client.organization.telemetryDestinations.list({ ...params });
const deleted = await client.organization.telemetryDestinations.delete(destinationID);
```

On the SDK client `client`, `list` accepts a params object, whereas `delete` needs the destination ID alone.